SEP-1686, the Model Context Protocol (MCP) Tasks proposal created on 2025-10-20, sets a standard and recommended order for clients: wait for the `notifications/tasks/created` notification, then begin polling for the task's state. Polling proactively without that notification should be treated as a fallback for constrained environments only, such as sHTTP where SSE streams are unsupported. The proposal is preserved as a historical record of the experimental tasks feature in the `2025-11-25` specification, so the current specification governs present requirements.